# Decision guide: choosing a version of the Claude web search tool

The web search tool for Claude comes in three versions, identified by the tool's `type` value.

| Version | What it offers |
|---|---|
| `web_search_20250305` | Basic web search |
| `web_search_20260209` | Adds dynamic filtering |
| `web_search_20260318` | Adds response inclusion control for agentic workflows |

**Is the workload search-heavy?** Basic search places every result in Claude's context window, and a large share of that text may have nothing to do with the request. Dynamic filtering, present in `web_search_20260209` and later, has Claude write and run code that screens the results first. Only relevant content then enters the context window, which lowers token use on requests that search a lot.

**Which model will run it?** Dynamic filtering works with Claude 4.6 and later models and with Claude Mythos Preview.

**Which platform hosts it?** Dynamic filtering is offered on the Claude API, Claude Platform on AWS, Claude Models on Google Cloud (Anthropic managed), and Microsoft Foundry deployments hosted on Anthropic. Claude Models on Google Cloud (Google managed) has only `web_search_20250305`, with no dynamic filtering, and Microsoft Foundry is otherwise listed as basic-only.

**Does filtering cost extra?** The filtering code runs through code execution, but those calls add no charges beyond standard token costs.

For example, a research feature using `claude-opus-5-6` on the Claude API can use `web_search_20260209` or `web_search_20260318` to get filtered results. A deployment on Claude Models on Google Cloud (Google managed) uses `web_search_20250305`, since that is the only version available there.